When a usage question names no dates, Claude answers it for the last 30 days. That is the default window in analytics chat, the Enterprise plan tab for asking about an organization's usage. Anyone who needs a different period should write it into the question: "for March" selects that month, "year to date" covers the year so far, and "since January 1" sets a starting date.